**Estimating how many permission prompts auto mode would cover**

Anyone deciding whether to use auto mode in Claude Code can get a figure drawn from their own recent sessions: an estimate of the number of permission prompts that auto mode could have taken care of. This appears as an auto mode recommendation, added on September 23, 2026 in Claude Code 2.1.281. The command that shows it is `/insights`.